Stopped installs count when an engineer audits an MCP tunnel in Claude Enterprise following a leaked token, and so do installs that sit together on one host or cluster. Each is queried separately: from its deployment directory under Docker Compose, or by its install name and cluster context under Helm. A host that was added later shares the certificate authority (CA) of its first host. The value collected from every install is its CA fingerprint.